Claude Ultra includes $200 USD of Claude API credits each month, twice the $100 USD that Claude Max includes. Claude Team works differently: rather than a fixed figure per subscriber, the plan receives one pooled monthly amount that can reach $500 USD at most. The Free, Pro, and Enterprise plans come with no subscriber API credits at all.